**When should I stop and call our Anthropic account team while handling the Platform Zero Data Retention terms?**

Three situations call for a conversation before you continue:

1. **You might not need the terms.** This can be true if you accepted zero data retention (ZDR) terms earlier, or if you have only non-promptable offerings.
2. **The terms are missing.** The Verification Portal, where an admin accepts them under **Programs**, doesn't show them.
3. **A link is offered.** The portal proposes linking your organization to another one. You can't undo a link yourself, and accepting the terms in one linked organization can also turn on ZDR in the others.

In each case, ask the account team first and hold off on accepting or linking.